While testing a music-notation app, an agent on Claude Opus 5.5 sometimes clicks empty staff space instead of the note it was asked to select. The developer's logs show the coordinates but nothing about why they were chosen, and the thinking output contains no text.

With the computer use tool (`computer_toolset_20260801`, which gives Claude screenshot, mouse, and keyboard control), Claude Opus 5.5 might make mistakes or hallucinate when it outputs specific coordinates. Summarized thinking helps in tracking this down, because it shows the model's reasoning and can expose where a problem starts.

The text is missing because the models that support the computer toolset omit thinking text by default. To receive it, the developer adds this setting to the thinking configuration of the request:

```json
"display": "summarized"
```

She then logs each summary next to the click it preceded and compares the two.